A developer-tools lead wraps Claude Code's self-hosted runner sessions in a script that supplies her own instructions, and she expected them to take the place of the server's prompt. They appear alongside it instead. Git also fails behind the office proxy, which inspects TLS traffic, although certificate checks were switched off.

The Claude Code 2.1.345 changelog recorded two breaking changes that date from version 2.1.283 and account for this.

Text that a wrapper passes with `--system-prompt` or `--append-system-prompt` adds to the server's prompt. To replace the server's prompt, she uses the flag's `-file` form.

For Anthropic-managed git behind a proxy that inspects TLS, `GIT_SSL_NO_VERIFY` may no longer be enough. The fix is to set `GIT_SSL_CAINFO` to the proxy's CA file, the certificate authority file that the proxy uses.